Workflows on the Claude API, meaning predefined series of calls to Claude, take a big task and break it into much smaller, more specific subtasks. Each step covers a single area. Since Claude is focusing on one subtask at a time instead of the whole job, the design lets it work more precisely and generally leads to higher accuracy.